**Q: I created an agent with `{"type": "agent_toolset_20260401"}` in its tools. Which individual tools can show up in the response? I only expected shell and file editing.**

More than those. Claude Managed Agents is in beta, and its Create Agent endpoint (`POST /v1/agents`, with the header `anthropic-beta: managed-agents-2026-04-01`) returns an agent object whose `tools` array contains your `agent_toolset_20260401` entry. That entry has a `configs` array of per-tool configuration objects, and eight tools can be configured there: `bash`, `edit`, `read`, `write`, `glob`, `grep`, `web_fetch` and `web_search`. The toolset therefore covers the two web tools as well as `write`, `glob` and `grep`. If your code walks through `configs`, make it handle all eight kinds of object.